"Prompting Claude Fable 5.2" spans a wide set of topics, all of which apply to Claude Mythos 5.2 as well as Claude Fable 5.2. The Claude Platform page addresses effort, early stopping, approvals, code ownership, progress updates and subagents. Further topics are built-up caution, instructions and harnesses that were written for earlier models, and reports and refusals.